**Q: Our "Engineering" group in the IdP contains "Backend" and "Frontend" as subgroups. After SCIM sync, Engineering in Claude Enterprise is missing those people. Bug?**

That's expected behavior. Claude's SCIM group sync recognizes direct group memberships only. When your identity provider (IdP) pushes memberships, any group-inside-group relationship is ignored, so Engineering in Claude shows only the people who are its direct members. Results can vary by provider: some flatten nested memberships before pushing, and in that case the Backend and Frontend people would arrive as direct members of Engineering. Check how your provider handles nested groups over SCIM to confirm which result you should see.